In a gardening advice chatbot, the code prints the first text block of each Claude reply and ignores everything else. Testers see cut-off answers, blank bubbles when Claude wanted a weather lookup, and odd output after declined requests.

Each Claude Messages API response carries `stop_reason`, which says why generation ended, and handling code should always read it. This Python dispatcher gives each situation its own handler, which the developer writes:

```python
def handle_response(response):
    match response.stop_reason:
        case "tool_use":
            return handle_tool_use(response)
        case "max_tokens":
            return handle_truncation(response)
        case "model_context_window_exceeded":
            return handle_context_limit(response)
        case "pause_turn":
            return handle_pause(response)
        case "refusal":
            return handle_refusal(response)
        case _:
            return next(
                (block.text for block in response.content if block.type == "text"),
                "",
            )
```

The default branch covers `end_turn` and treats every other value as complete, so apps with structured outputs or strict tools should add `schema_enforcement_failed`. Requests that enable Resumable Messages (beta) follow that feature's own steps for the five named values.